`client.files.delete(...)` takes one thing, a file ID, and removes the matching file from the Claude Files API. In the Anthropic Python SDK the ID can be typed as a literal string or read from the object that an earlier `client.files.upload` call returned.

```python
# ID written as a literal string
client.files.delete("file_011CNha8iCJcU1wXNR6q4V8w")

# ID taken from an earlier upload result
client.files.delete(uploaded.id)
```

Deleting is free, like uploading and listing. A file that is never deleted persists, unless it was uploaded with an optional expiry and reaches it.